Inter, Roboto, Arial and system fonts are the overused font families that Anthropic tells Claude to avoid in frontend work. Three more marks of a generic AI-generated look sit beside them: clichéd color schemes, purple gradients on white backgrounds in particular; layouts and component patterns that are predictable; and cookie-cutter design with no character specific to its context. All four appear as things to avoid in the `<frontend_aesthetics>` prompt of Anthropic's November 12, 2025 article "Improving frontend design through Skills."